**A request just ran but its tokens aren't showing (Claude Platform on AWS)**

A short gap is expected: token data can take a few minutes after a request to reach the Claude Console's **Usage** page, which reports token usage by model, workspace, and dimension for Claude Platform on AWS. For per-request facts such as status, token counts, time, model, and workspace, a different page exists. It leaves out the text of prompts and responses, needs the Admin role, and is called **Logs**.